**Q: I looked at the agent definition for one thread in a Managed Agents multiagent session and couldn't find the roster on it. I think it just isn't there and I need the session itself. Am I right?**

You are. In the beta Managed Agents Sessions API on the Claude platform, a `BetaManagedAgentsSessionThreadAgent` does not repeat the multiagent roster. Read the roster from `Session.agent` instead.

What the thread agent does give you is the resolved `agent` definition for a single `session_thread`, taken as a snapshot of the agent at thread creation time. The session-level counterpart, `BetaManagedAgentsSessionAgent`, is likewise a snapshot, but of the agent at session creation time.